**Q: For one risky tool on our managed MCP server, I want a sign-off every single time, with no "allow for this session" shortcut. Can Claude Desktop on 3P do that?**

Set the tool to `"ask"` in the `toolPolicy` of its `managedMcpServers` entry (the tool name here is an example):

```json
"toolPolicy": { "issue_refund": "ask" }
```

Every call that Claude makes to the tool then needs approval, and the prompt offers no approval lasting for the session or longer.

One gap affects your goal of a human sign-off: a plugin's hook can answer the approval prompt in the user's place. To prevent that, turn off user hooks, so that only the hooks your Claude Code managed settings provide will run.